**Q: Designing a database table that mirrors our Claude Managed Agents agent definitions. What columns do I need, and which should be NOT NULL?**

Nine columns cover the fields you set on an agent, the persisted configuration that sessions reference by ID. Two are required:

- `name` (string): a human-readable name
- `model` (string or object): the Claude model ID, optionally with settings

The other seven are optional and can be nullable:

- `system` (string): the system prompt
- `description` (string): a description of the agent
- `tools` (array): the agent toolset, MCP toolset and custom tools
- `mcp_servers` (array): MCP server connections
- `skills` (array): skill references, 500 at most
- `multiagent` (object): subagents, dynamic workflows and the advisor
- `metadata` (object): arbitrary key-value pairs

Since `model` can be an object, give that column a type that holds both forms.